**Supplier pages clogging a restocking agent's logs**

For a chain of hardware stores, an agent checks supplier sites for lead times. Claude Opus 5.6 uses the web fetch tool with dynamic filtering, writing and running code that picks out the delivery estimates. Still, every logged API response is stuffed with whole supplier pages that nobody reads.

This is the default. With `"response_inclusion": "full"`, the Claude API keeps fetch result blocks even when a completed code execution call in the same response already consumed them. On `web_fetch_20260318` or later, the value `"excluded"` drops those nested `server_tool_use` and result block pairs entirely, which suits agentic workflows that have no use for raw page content.

Token usage stays the same. Direct fetches, and fetches from code execution calls that paused before completing, still return in full. Azure-hosted Microsoft Foundry deployments lack this option.